**The Linked billing status check: `400`, `404`, and `503`**

The status check, `GET /v1/user_profiles/{id}`, tells your back end whether a customer is linked under Linked billing in Claude Platform OAuth (a Beta Service, so behavior can change). Three of its error statuses read as follows:

| Status | Meaning |
| --- | --- |
| `400` | The beta header is missing, or `oauth_app_id` isn't in the form of a client ID |
| `404` | The user profile doesn't exist |
| `503` | Retry with backoff |

`oauth_app_id` carries your app's client ID, and `{id}` is the customer's user profile ID (`uprof_…`).